Once a refresh token has expired or otherwise lost its validity, an app that uses signing in with Claude, a Beta Service, has to take the person through sign-in again. The app learns this when it sends a token request with `grant_type` set to `refresh_token` and the request is refused. The error code that signals a refresh token in this state is `invalid_grant`.